Empathy toward other community members, graceful acceptance of constructive criticism and respect for differing viewpoints and experiences are three of the things asked of people who take part in Anthropic's K-12 teacher skills project. The other two are welcoming, inclusive language and a focus on what is best for the community and the project. Together these five make up the "Expected behavior" list in the Code of Conduct of the GitHub repository anthropics/k12-teacher-skills.